A museum kiosk shows exhibit explanations word by word as they arrive from the Claude API. When the text stalls midway, visitors face a frozen screen for minutes, so the developer has started writing a watchdog goroutine in Go.

The Anthropic Go SDK already has a stream idle timeout, which is a limit on how long a started stream may go without data. By default, such a stream fails after 5 minutes of silence. `option.WithStreamIdleTimeout()` changes the limit, and it can be passed either to the client or to a single request.

The kiosk would pass a shorter limit to `anthropic.NewClient()` so that a stalled explanation fails sooner and the screen can reset, making the watchdog unnecessary. The opposite need is covered too: a value of `0` removes the idle limit altogether.

```go
// No idle limit on streams
client := anthropic.NewClient(option.WithStreamIdleTimeout(0))
```